Account tracking is a Sales use case for Claude Cowork. Cowork reads four kinds of evidence about a customer account: product usage data, support tickets, NPS survey responses and the success plan, which records the goals agreed with the customer. It weighs them together and writes an account health summary. The summary rates the account green, yellow or red and names two actions to take this week.